`nonce`, `auth_time`, `email_verified` and `amr` are the four claims that an ID token from a refresh leaves out in signing in with Claude (Beta Service). The `sub` claim, the stable identifier for the person's Claude account within the app, stays the same as at sign-in. A refresh returns this ID token when its scopes include `openid`. Because the token has no `nonce`, the app must not check that claim on it.